# Worked example: how the ralph-loop plugin keeps its loop state

The plugin-settings skill, part of the plugin-dev toolkit in the `anthropics/claude-plugins-official` repository, documents a way for Claude Code plugins to store configuration and state in a markdown file with YAML frontmatter (the structured fields between two `---` lines). It cites the ralph-loop plugin as a real-world example. That plugin's state file is `.claude/ralph-loop.local.md`:

```markdown
---
iteration: 1
max_iterations: 10
completion_promise: "All tests passing and build successful"
---

Fix all the linting errors in the project.
Make sure tests pass after each fix.
```

Three frontmatter fields describe the loop: `iteration`, `max_iterations` and `completion_promise`. The markdown body below them is the task prompt.

According to the skill, the plugin's hook, `stop-hook.sh`, handles this file as follows. It first checks whether the file exists and exits quickly if it does not, because the loop is then not active. When the file is present, the hook reads the iteration count and `max_iterations`, extracts `completion_promise` for loop termination, reads the body as the prompt to feed back, and updates the iteration count on each loop.

Two general snippets in the skill's quick reference cover the same kinds of step. The existence check is called the quick-exit pattern, and `my-plugin` stands for the plugin's name:

```bash
if [[ ! -f ".claude/my-plugin.local.md" ]]; then
  exit 0  # Not configured
fi
```

The body, meaning the content after the second `---`, is extracted with `awk`:

```bash
BODY=$(awk '/^---$/{i++; next} i>=2' "$FILE")
```

Run against the file above, this leaves `BODY` holding the instructions about fixing linting errors and keeping the tests passing.